A contractor writing automation for a retailer passes an identifier for the client's bucket, and the API rejects it as the wrong kind of ID. She needs to know which values trigger the rejection.

She is working on Claude Platform on AWS with External Storage, the beta Claude API feature for buckets registered from an organization's own cloud account. The error is `invalid_storage_arn`, HTTP status 400, and it arises there in two cases:

1. The External Storage ID in the request is neither a bucket ARN nor an `estrg_` ID.
2. The ID is an `estrg_` ID, but it belongs to AWS storage.

A bare bucket name falls under the first case. The second is easier to miss, since the prefix looks right. In both cases, AWS storage should be named by its bucket ARN:

```
arn:<partition>:s3:::<bucket_name>
```